A university IT administrator, Hana, has three Zoom jobs to plan: showing a signed-in lecturer their profile, listing every user, and making changes to users across the board. She must decide which permissions each job's app should request.

In Zoom OAuth these permissions are called scopes. The Zoom plugin's authentication-flows guide, published in Anthropic's knowledge-work-plugins repository, lists three common ones for users:

- `user:read` reads a user profile.
- `user:read:admin` reads all users and is an admin scope.
- `user:write:admin` manages all users and is also an admin scope.

Hana matches them in order. The profile page takes `user:read`, the full listing takes `user:read:admin`, and the job that changes users takes `user:write:admin`. Since the guide advises requesting only the scopes an app needs, the listing job goes without the write scope.